**My plan is to save Zoom Team Chat JIDs to my database untouched, with no cleanup or reformatting first. Is that the right call?**

Yes, that matches the advice in the JID formats quick guide, part of the team-chat skill in the partner-built Zoom plugin for Claude (anthropics/knowledge-work-plugins repository). JIDs are the values that identify users and bots in Zoom Team Chat, and the guide gives two tips that apply here: "Treat JIDs as opaque identifiers" and "Store them exactly as received." Opaque means the value is handled as a single whole, without reading meaning into its contents. In practice, the value written to your database should be the same one your integration received, with nothing altered along the way.